A café owner finishes closing up late at night and only then has time to think about her sales. She wants advice about her own shop, in her own language, at that hour. Grab's Merchant AI Assistant is built for such a moment. Anthropic's case study says it functions like a dedicated business consultant available around the clock. Claude powers the conversational heart of the Assistant, and it processes merchant-specific data to deliver personalized recommendations tailored to each business, so the advice reflects that merchant's context and goals. The Assistant operates across Grab's 8 regional markets and handles multiple regional languages, which the case study says it does while maintaining consistent quality.